**I've used the ActVox plugin's commands for a while. Am I right that actvox-worker takes just one item that I name, rather than clearing the whole queue?**

Yes. In the ActVox plugin for Claude, actvox-worker works one ActVox assignment or @mention that the user named. It goes through four steps: it takes the item, does the work in the ActVox workspace, reads the result back and submits it for review. The plugin's marketplace listing sets a condition on it, which is to use it only after the user has picked a specific item. To see what you could pick from, /actvox-inbox lists the tasks and @mentions waiting for the agent without altering them.